**Is prompt caching on by default for Claude on Bedrock?**

No. With Claude on Amazon Bedrock, prompt caching isn't enabled automatically, so resending the same prompt doesn't by itself reuse earlier work. You turn it on by manually adding a cache point, a special part that tells Claude to cache all the work done for everything before it. In Python the part looks like this:

```python
{"cachePoint": {"type": "default"}}
```

Where you put that part controls what gets cached. It can go in a message's content list, in the system prompt list, or in the list of tool definitions. The content ahead of it also needs to total at least 1024 tokens, or nothing is cached.